Estimating what a Claude API application spends means looking at what the model writes as well as what it reads. Two questions cover that side when the profile is built from code: how long are the visible responses, and what ceiling has the request set on output? The ceiling is the `max_tokens` value, and the pair of questions is the profile's output check.